Testers at a game studio paste crash logs into a bug-triage assistant all day. The developer's plan is to do nothing until the conversation is too big for the model, then ask Claude for a summary as a recovery step.

On-demand compaction, the Claude API beta behind the `compact-2026-09-04` header, cannot serve as that recovery. A compaction request carries the conversation as it stands, and those messages must still fit the model's context window. Once the history has outgrown the window, it is too late to compact it.

The assistant should act sooner. After each turn it can add `input_tokens` and `output_tokens` from the last response's `usage` (plus `cache_read_input_tokens` and `cache_creation_input_tokens` when prompt caching is on) and compare the sum with a limit near its real input budget, below the context window. Passing that limit is the cue to send `"compaction": {"type": "summarize"}`.